`files_from_dir` is a helper in the Anthropic Python SDK that supplies the files in a custom skill's directory when the skill is created for Claude. A custom skill is an organization's own expertise package, stored as a folder. The helper lives in `anthropic.lib`, so it has its own import line next to the one for the `Anthropic` client class:

```python
from anthropic import Anthropic
from anthropic.lib import files_from_dir
```